`mcpServers`, under `networkPolicy.egress` in the Claude Enterprise MCP tunnel Helm chart, names the MCP servers that the egress (outbound traffic) policy allows. While the list is empty, all pods in the Helm release's namespace are allowed. The first entry ends that default. From then on, every server that the stack routes to needs its own entry, including servers in the release's namespace. The policy works only where the network plugin enforces NetworkPolicy.